Rotating the secret of an environment variable credential in the Anthropic Terraform provider takes two edits to the `anthropic_beta_vault_credential` resource: the new secret and a different version number. Any number works, and it never reaches the API; changing it is what makes Terraform send the configured secret in place. The secret, which is substituted into the agent's outbound requests, is sensitive, write-only and absent from responses. Under `auth.environment_variable`, the secret is `secret_value_wo` and the number is `secret_value_wo_version`.

```terraform
secret_value_wo         = "rotated-secret-value"
secret_value_wo_version = 2
```